**Reply to a colleague: "Whom do I ask, and for what?"**

Hi Priya,

You asked what stands between us and trying risk detection, the feature of self-hosted Claude Managed Agents that reviews agent sessions and flags risks. The requests go to several different people, so here they are in order.

Start with access to the product itself. Self-hosted Claude Managed Agents is requested from our Anthropic account team. Check one thing before you write to them: if you belong to a Claude Console organization that already has access, you only have to sign in at platform.claude.com and switch to that organization.

Next come three requirements for risk detection specifically.

1. **Ask whoever maintains the server which release it runs.** It has to be a release that includes risk detection. If ours doesn't, the server needs an upgrade.
2. **Ask for the `admin` role** in the console on our server, or pair up with someone who holds it. Setup requires that role.
3. **Ask the owner of our inference provider account about Claude Haiku 5.5.** The credential that the server uses for inference must be able to call `claude-haiku-5-5`. What that takes can differ by provider, so have them confirm it for ours.

You also mentioned wanting alerts in your inbox. Risk detection can send email alerts, but only if email has been set up on the server first. Add that to your message to the server maintainer so that it is finished before anyone turns the feature on.

When all of this is in place, hold off on the final button until we have agreed on the agent list. The first check begins immediately, sends recent session content to the inference provider, and is billed to us.

Best,
Tomás